Appending a comment after your tool results closes Claude's turn, and the Claude Messages API refuses that while a server tool has yet to run. The rule covers text and any other content following the `tool_result` blocks in the reply to a mixed `tool_use` response. The outcome is a 400 `invalid_request_error`. Under programmatic tool calling (tools called by code in `code_execution`) it includes `only tool_result blocks are allowed`; for a waiting web search it includes ``was found without a corresponding `web_search_tool_result` block``.